**`managed_mobile_apps_enabled`**

In Anthropic's Compliance API (`GET /v1/compliance/activities`), `managed_mobile_apps_enabled` is an update within a `ClaudeOrganizationSettingsUpdated` activity. It records that the "Mobile app restriction" setting was changed to allow or block Claude for Intune. A `current_value` of false means Claude for Intune is blocked, which matches the option "Block all mobile apps". True or null means it is not blocked, which matches "No restriction" and "Block unmanaged apps". A null `previous_value` means the value had never been saved, and that has the same effect as true.

```json
{
  "type": "managed_mobile_apps_enabled",
  "current_value": false,
  "previous_value": null
}
```